Latency, cost, team expertise and maintenance burden count as much as features, according to a tip that Anthropic's Engineering plugin gives its users. The tip calls these non-functional requirements and recommends putting them in the request. It appears under the title "Include non-functional requirements" in the `/architecture` skill, which produces Architecture Decision Records (ADRs) or evaluates system designs and lives in the anthropics/knowledge-work-plugins repository on GitHub.